**Bringing a new tool into tax prep**

An owner may want tax prep to draw on a tool that is neither connected nor on the list. Claude's response in that case is to offer `build-connector`, which looks in the connector directory first and uses Zapier if that doesn't supply the connection; hand-building against a raw API is ruled out. The newly connected tool is then treated as one more optional connector, with no change to the approval gates. This route exists because tax-season-organizer, a skill in Anthropic's small-business plugin, regards the connectors it names as tested paths rather than a limit.